The tool runner, refusal fallback middleware and MCP helpers are three conveniences that Anthropic's beta Rust SDK for the Claude API does not include. Without a tool runner, a Rust application writes its own manual tool-use loop. Without MCP helpers, it reaches an MCP server's tools through the MCP connector, or it declares those tools as its own. Server-side `fallbacks` stand in for the missing middleware on platforms that offer them.